# Worked example: reusing a past-performance write-up

A small business is answering a new solicitation and has a 2024 proposal on file. The grant-rfp-writer skill in Anthropic's Small Business plugin tells Claude to start from the closest prior response and adapt it. Its drafting reference says this is how experienced bidders hit volume, and that reused language has usually already survived an evaluation.

**Reading the old text.** The instruction is "Adapt, do not paste." Every reused paragraph is read against the current requirement, looking for the three reliable failures of copied text: the wrong agency name survives, an outdated number survives, or the paragraph answers last time's requirement rather than the one now asked.

**Matching the wording.** Suppose the evaluation criterion reads "demonstrated experience with occupied-facility work." The adapted text uses that phrase. Evaluators score against a sheet, often quickly, and the reference calls a findable match basic courtesy to the reader, not a trick.

**Meeting a missing figure.** The old proposal gives only an approximate contract value, while the new solicitation wants exact numbers. The skill has Claude insert a gap marker, a note flagging missing information, and ask:

```
[NEEDS RAY] Section 3, past performance ref #3 — need the contract value
and period for the Millbrook school district job. Says "approximately
USD 200k" in the 2024 proposal; the solicitation wants exact figures.
```

This note has all three properties the reference asks for. It names who can answer (Ray), says exactly what is needed (contract value and period), and says why the existing text falls short (exact figures are required).

**Re-reading afterward.** With the draft done, the requirement is read again and checked literally. The reference identifies a well-written answer to an adjacent question as the single most common scoring failure.